An investor comparing AI application companies wants two things about a slide-making startup: how many staff serve how many users, and how much of the product depends on one model provider.

For Gamma, the AI-powered presentation platform, Anthropic's customer story gives both answers. At the time of the story, Gamma had a 16-person team that supported 17 million users, and Claude powered well over half of Gamma's AI features. Co-founder Jon Noronha connected the quality of the models to staffing: "One benefit of models like Claude being so good is that we haven't had to build a huge team around AI." The investor should record the headcount, the user count and Claude's share as a snapshot from when Anthropic wrote the story, and note that the share is given as "well over half", with no exact percentage.